**Reversible and permanent removal of a plugin under review**

Removal from members comes in two forms in the Claude Enterprise Plugins API. The reversible option applies to organization-owned plugins, those whose `owner` is `{"type": "organization"}`. The other option is permanent. Either one takes a plugin away from members while it is being reviewed, which is the last, optional step of a security inventory job that has listed plugins, flagged some and downloaded their files.